**Q: All our response shapes already live in an OpenAPI spec. Do I really have to rewrite them as classes in my language before Claude's structured outputs will work?**

No rewrite into language types is needed. Structured outputs, the Claude Platform feature that makes Claude's response follow a JSON schema, accepts a raw schema, meaning plain JSON sent with the request. That route is meant for three situations: the schema is stored in a file, it comes from an OpenAPI spec like yours, or your code assembles it at runtime. In each case the schema doesn't originate from a type in your programming language. Schemas taken from OpenAPI need some cleanup first: drop non-JSON-Schema keywords such as `nullable`, remove unsupported features, and set `additionalProperties` to `false` on each object.